Claude Mythos 5.2 can be reached by verified organizations on two confirmed platforms: the Claude API and Claude Models on Google Cloud (Anthropic managed). The docs don't list it for Claude Platform on AWS, and any other platform should be confirmed on the model's docs page. For rate limiting, `claude-mythos-5-2` has no separate allowance: one combined limit covers it together with Claude Mythos 5.1 and Claude Mythos 5.